For a developer meetup, a speaker is preparing a demo that sorts board-game reviews instantly with Claude Haiku 5.5 and `thinking={"type": "disabled"}`, which that model takes at `high` effort or lower. Attendees will copy the repository into their own accounts, so she wants one accurate slide on data handling for this mode and for an optional header in her sample.

Turning off thinking on the Messages API endpoint `/v1/messages` is eligible for zero data retention, with restrictions applying to Covered Models. It's also HIPAA eligible.

The header is the exception. Her sample can send the beta header `thinking-display-titles-2026-12-01`, which relates to thinking titles, and thinking titles aren't HIPAA eligible. A request from a HIPAA-enabled organization that sends this header returns a 400 error. She leaves the header out of the default configuration and notes on the slide that HIPAA-enabled organizations shouldn't add it.